# Runbook: Signing Out of `ant` Before Handing Back a Laptop

Use this runbook when a Linux or macOS machine that holds logins for `ant`, Anthropic's command-line tool for the Claude API, is leaving your hands.

**What is on the machine.** Each `ant auth login` opened a browser, exchanged for a short-lived token and saved a profile, which is a named login that replaces a static API key. Profiles sit under `$ANTHROPIC_CONFIG_DIR`, by default `~/.config/anthropic/`. A profile has two files: `configs/<profile>.json` holds its settings and `credentials/<profile>.json` holds its tokens.

**1. See what is in use.**

```sh
ant auth status
```

The output names the credential source and profile that won. Read it yourself. The command only reports status, so a cleanup script should not treat its exit code as a health check.

**2. Log out with the base URL removed.**

```sh
env -u ANTHROPIC_BASE_URL ant auth logout
```

This deletes the active profile's tokens. From `ant` 2.9.0, logout also revokes them, and the revocation goes to the profile's saved `base_url` or, failing that, to `ANTHROPIC_BASE_URL`. If that variable names a proxy or gateway, a plain `ant auth logout` hands it your tokens. The `env -u` prefix drops the variable for this one command.

**3. Remove everything if the machine is being returned.**

```sh
env -u ANTHROPIC_BASE_URL ant auth logout --all
```

With `--all`, every profile is deleted.

**4. Check for jobs that depended on your login.** Interactive login is meant for development on your own machine. Any CI job, server or container that was borrowing it belongs on Workload Identity Federation, which is the method for non-interactive workloads.